**Three request body inputs: flags, stdin, `@file`**

Flags, a stdin document and `@file` references are the input mechanisms of `ant`, the command-line client for the Claude API. Flags carry scalar fields and short structured values. A stdin document, meaning JSON or YAML read from standard input, carries nested or multiline bodies. An `@file` reference pulls the contents of a file into a string or binary field. The shape of the data decides which mechanism is right.